**Exposing a tool from a TypeScript MCP server**

Making a function available as a Model Context Protocol (MCP) tool takes three things: the tool's name, its configuration, and the async code that runs it. In the example weather server, the configuration carries five fields (`title`, `annotations`, `description`, `inputSchema`, `outputSchema`), and the async code receives the input arguments, destructured as `{ state }` for `get_alerts`. The TypeScript MCP SDK, version 2.0.0 or higher, accepts all three in that order through `registerTool` on the server instance:

```typescript
server.registerTool(
  "get_alerts",
  { title: "Get Weather Alerts" /* remaining fields omitted */ },
  async ({ state }) => { /* ... */ },
);
```